To answer a question raised as a GitHub issue on Anthropic's claude-cookbooks repository, a model reply gives an explanation first, then links to documentation, then sends follow-up questions to the Discord at https://anthropic.com/discord. In the sample, the question concerns the `cache_control` parameter, and the link goes to the prompt caching documentation at https://docs.claude.com/en/docs/build-with-claude/prompt-caching. This sample is the Question Response in the `review-issue` command.